**I'm going through the EFS Terraform for a customer's S3 bucket line by line. Does Anthropic actually call everything the verify role is allowed to call?**

Not at the time the file was written. The Enterprise Frontier Safeguards (EFS) Amazon S3 Terraform file gives the verify role, the one behind "Test setup" and later checks, five grants for calls Anthropic was not making then. They are included so that a future use won't require updating the setup:

- `ReadInventoryManifests`: `s3:GetObject` on `manifest.json` and `manifest.checksum` files under `inventory/` and `safeguards-data/inventory/`
- `ListInventoryReports`: `s3:ListBucket` for those two inventory prefixes
- `ReadBucketTags`: `s3:GetBucketTagging`
- `ReadIntelligentTieringConfiguration`: `s3:GetIntelligentTieringConfiguration`
- `DescribeBucketKey`: `kms:DescribeKey` on the bucket's KMS key

A comment above each of these statements in the `anthropic-verify` policy marks it as such.